**I ran a Claude Code plugin install with `--marketplace` pointing at a new repo, and it said the marketplace is "already added from a different source." I've never added this repo before, so what is it complaining about?**

The conflict is over the marketplace's name, not the repository. When you pass `--marketplace <source>` to the plugin install command, whether inside a session or from your shell, Claude Code fetches the marketplace's catalog from that source. If the catalog carries the same name as a marketplace you previously added from somewhere else, you get this error:

```text
Marketplace "acme-tools" is already added from a different source (github:acme/plugins). To use this source instead, remove that marketplace first with /plugin marketplace remove acme-tools.
```

Claude Code leaves the marketplace you already had in place and does not swap in the new one. The plugin you asked for is not installed.